Connect tokens and setup tokens are the two kinds of token that an MCP tunnel in Claude Enterprise uses. Both are created in claude.ai by an Owner, which here means a person with the Owner or Primary Owner role, and that person selects the lifetime of the token. A token of either kind is tied to a single tunnel, so a connect token or setup token made for one tunnel does not work for another.